The cold-start-interview skill of Anthropic's privacy-legal plugin (claude-for-legal repository) reports each integration with one of three markers. ✓ means connected and tested. ⚪ means configured but not verified, and the user is told to open their MCP (Model Context Protocol) settings to confirm. ✗ means not found, and the report names the manual fallback and how to connect. Anyone who sets up a connector later can re-run the check:

```
/privacy-legal:cold-start-interview --check-integrations
```